Marcus trains new help desk staff, and he notices how much call time goes to phrases like "no, the box below that one." He wants agents to show customers where to look. According to the co-browsing guide in the partner-built Zoom plugin (anthropics/knowledge-work-plugins), Zoom Cobrowse provides annotation tools with which agents guide customers visually during a shared browsing session. The guide names three. The pen tool highlights form fields, the rectangle marks important sections, and the pointer directs attention to specific elements.

Marcus can teach one tool per need: the pen for the next field to fill in, the rectangle for a whole area of the page, and the pointer for a single element. In the guide's sample customer page, the setting `allowAgentAnnotation: true` lets the agent highlight fields, while `allowCustomerAnnotation: false` keeps the customer from annotating.